**Building a Friday shout-out for new Claude Academy badge earners. What do I read?**

*The bot is in Java, but the examples I've seen are JSON.*

Call `badgeIssuedAt()` on each enrollment. In the Admin API's JSON, the field is `badge_issued_at`, and it tells you both whether the member got the course's badge and when. If the bot ever moves to another language, C# and Go name it `BadgeIssuedAt`, and PHP names it `badgeIssuedAt`.

Don't reuse it as a completion signal. Some courses have no badge, and badges can be deleted or revoked, so completion means `status.type` is `completed`. The enrollments endpoint is available to Claude Enterprise organizations only, and not to those with HIPAA readiness enabled.